How was Claude Opus 5 evaluated for safety, and what was decided about deploying it? Both questions are addressed in one place. A developer building on `claude-opus-5` who needs that record of safety evaluations and deployment decisions should open the model's system card, which Anthropic hosts at https://www.anthropic.com/claude-opus-5-system-card.